**Which idle to trust after interrupting a session**

Interrupting a Claude Managed Agents (beta) session produces an idle that reflects your request and not the agent finishing with a dynamic workflow run. If some run has ended since the last idle you counted, skip this one and keep waiting; with no run ended in that span, handle it the way you handle other idles. Following an interrupt, the `session.status_idle` worth counting is one that arrives after the client has sent one of two events: `user.message` or `user.define_outcome`.